**Observing automatic model changes in Claude Code**

When Claude Code falls back to another model automatically, or restores a model as you resume a session, nobody requested the switch. A hook that needs to notice such a change must be registered on PostModelSwitch, the only one of the two model-switch events that these changes reach. Claude Code skips PreModelSwitch (v2.1.251 or later) for them, so a blocking hook on that event won't stop a fallback or a restore.